At an online furniture retailer, a developer is tidying up unused access for Claude in Slack. Her cleanup script marks one set of connectors as unused because the list of places it is attached came back empty. A colleague remembers attaching it organization-wide months ago.

Both can be right. The set is a Claude Tag Bundle, a named set of access such as connectors and repositories, and its attachments are called targets in the Claude Tag API, a beta for Claude Enterprise organizations. Targets include only channels and workspaces. An attachment to the Slack defaults, the organization-wide values set in claude.ai, never appears among them. An empty result from `client.beta.organization.claude_tag.bundles.targets.list` in the Python SDK doesn't prove that a Bundle is unattached, so she should look in claude.ai for a Slack defaults attachment before treating it as unused.